**Q: Hey, quick sanity check. If I give interns Claude Viewer, can one of them wipe a stored file by mistake, or add files of their own?**

Neither is possible with that role. In Claude Models on Google Cloud (Anthropic managed), uploading with `POST /v1/files` requires `files.create`, and removing with `DELETE /v1/files/{file_id}` requires `files.delete`. `roles/claude.viewer` has neither permission, so Google Cloud answers both requests with an HTTP 403 error. Of the predefined roles, only `roles/claude.user` and `roles/claude.admin` can change stored files, and each has both permissions. An intern moved up to Claude User for uploads gains deletion at the same time. With Viewer, interns can still list files and download their content.